Subagents, the agents that handle delegated subtasks, should be used frequently with Claude Fable 5, which dispatches them in parallel more readily than prior models do. The prompt should include explicit guidance on when delegation is appropriate. Keeping subagents long-lived, so that their context carries across subtasks, saves time and cost through cache reads and avoids a bottleneck on the slowest subagent.